After ranking a few hundred accounts from best to worst, the owner of a courier service wonders whether she has to study all of them to see a pattern.

She does not. The lead-finder skill in Anthropic's Small Business plugin builds an Ideal Customer Profile, a description of a business's best customers, by comparing only the two ends of the ranking. Customers are first ordered by value, which combines total revenue and tenure in years with a discount for slow payment. The method then takes the top quartile (the top 25%) and the bottom quartile (the bottom 25%) and ignores everyone in between. The skill's guide is blunt about why: "The middle tells you nothing." The next step looks for what separates the two groups, such as industry, size or how they arrived.